What can a device do with the credential that Anthropic gives a verified iOS or macOS app? It can send messages to the Claude API and count tokens, nothing more, within the developer's workspace and for 1 hour. The credential says which app is calling but not which person is using it, so behavior that differs from one user to another must be written in the app's own code. This credential is the App Attest access token, which apps obtain through the beta Claude for Foundation Models Swift package on the OS 27 betas.